**Why did Claude Code leave a `TODO(human)` comment and stop?**

*Learning style is on. Claude put `TODO(human)` in my file and quit working. Bug?*

No, this is how the Learning output style in Claude Code hands you a piece of the work. The `TODO(human)` comment marks where your code belongs. Along with it, Claude sends a "Learn by Doing" request in three parts: Context describes what's already built, Your Task says what to write, and Guidance lists what to weigh. Claude then waits for you. Write your lines at the comment and tell Claude you're done. It replies with one `Insight`, a short explanatory note about the code you wrote, and carries on with the task.